**Headers of the Archive Deployment endpoint**

Archive Deployment (`POST /v1/deployments/{deployment_id}/archive`) is the beta Claude API endpoint that archives a Claude Managed Agents deployment, a configured instance of an agent. It lists three headers, and each of them is optional:

- `anthropic-version` takes a string.
- `anthropic-beta` takes an array of `AnthropicBeta` values.
- `anthropic-workspace-id` takes a string.